**Settings > Add-ins** is the page of the Microsoft 365 admin center where GCC, GCC High, and DoD tenants deploy Claude for Microsoft 365 in Claude for Government. The page belongs to Microsoft's Centralized Deployment. These tenants use it because Microsoft doesn't offer its **Integrated apps** page in its government clouds. Claude for Microsoft 365 is an Office add-in that opens Claude in a pane in Excel, Word, and PowerPoint, and it is in early access in Claude for Government.